`CLAUDE_CODE_AUTO_MODE_SERVER` set to `0` does not stop review requests after the built-in Auto mode safety check ends on February 16, 2027. From then on, Claude Desktop on 3P sessions ask the provider, such as Microsoft Foundry, for the safety review even with that value. If you rely on the variable to keep Code sessions from sending session details to your provider, turn off **Allow Auto mode** (`autoModeEnabled`) before the check ends.